To see at a glance which tools are available for clinical trials, Medicare coverage policies, diagnosis codes and provider identifiers, users of Anthropic's Prior Authorization Review Skill have a one-file guide. Four MCP connectors are described in it, namely Clinical Trials, CMS Coverage, ICD-10 and NPI. The file is `references/tools.md` in the skill's folder of the anthropics/healthcare repository on GitHub, and its title is "Healthcare MCP Tool Reference".